A release freeze is on for a climbing-gym membership app, so no file may change until Monday. Its developer would still like to know what a move to Claude Opus 5.6 will disturb, and has started grepping for model calls by hand.

Claude can produce that report without touching the project. The prompt is:

```text
/claude-api list what breaks moving to claude-opus-5-6. Don’t edit code.
```

The check is worth running because requests that work on the current model can return a 400 error on Claude Opus 5.6 if only the model ID changes.

Once the freeze ends, a second prompt has Claude carry out the migration of the existing project:

```text
/claude-api migrate this project to claude-opus-5-6
```

The first prompt only lists problems, and the second is the one that changes code.